**Q: Hi all, I'm new to reading these logs and ran into `claude_academy_inference_enabled`. "Inference" sounds technical. What did someone actually change?**

They changed the organization setting that lets members use Claude in Claude Academy. You're looking at one entry in the `updates` array of a `ClaudeOrganizationSettingsUpdated` activity, which the Claude API returns from `GET /v1/compliance/activities`. The `type` field names the setting, `previous_value` is what it was immediately before, and `current_value` is what it became. For instance, this entry shows the setting being switched on:

```json
{
  "type": "claude_academy_inference_enabled",
  "previous_value": false,
  "current_value": true
}
```

Both values are optional booleans that can also be null.